A developer at a property-management firm is connecting a tenant-email sorter to Claude. A tutorial shows an option for a credential that lasts indefinitely, but his Claude Console screen lacks it, and he can't pick a date far in the future either. He suspects a bug.

An organization policy explains this behavior. When creating a Developer API key, the usual expiration choices are a preset (3 hours, 1 day, 7 days, or 30 days), a custom date and time, or **Never**. If the organization has a maximum expiration policy, the Console limits presets and custom dates to that maximum and doesn't offer **Never**.

He should pick an expiration within the allowed maximum and plan to rotate. A key's expiration can't be changed after creation, so the email sorter will need a newly created key before the current one runs out.